At a ski rental chain, staff photograph returned boards so Claude can note scratches. The feature runs on Amazon Bedrock (bedrock-runtime), and a developer is asking what would change on the platform called simply Amazon Bedrock, both for today's requests and for an agent planned later.

Today's requests would follow the same rules. Claude's vision feature in the Messages API has identical restrictions on the two platforms: images go in as base64-encoded data only, each one is limited to 5 MB (base64-encoded), and the total request size is lower. Switching would not let the shop send links or bigger photos.

The planned agent is where they part. Amazon Bedrock also lists vision in Claude Managed Agents, for all models, with base64 sources only. Amazon Bedrock (bedrock-runtime) lists just the Messages API. An agent that inspects board photos in Managed Agents therefore belongs on Amazon Bedrock.